Which Bedrock option handles Bengali? A developer at a secondhand clothing marketplace sees both Amazon Bedrock and Amazon Bedrock (bedrock-runtime) and suspects that only one can turn sellers' Bengali and Hindi descriptions into English listings.

For languages, the two are alike. Amazon Bedrock and Amazon Bedrock (bedrock-runtime) both offer Claude's multilingual support for all models through the Messages API, where it is always on. The listing feature can be built from Messages API requests on either one, with a system prompt that names the input and output languages.

They also share a limit: Managed Agents is not listed for multilingual support on either. If the marketplace later wants a multilingual agent on Managed Agents, the platforms that list it are the Claude API, Claude Platform on AWS and Claude Models on Google Cloud (Anthropic managed).